A rival shop could benefit from the bike-fitting method that a cycling retailer has refined over the years, so before packaging it for Claude the developer asks who else would be able to call it, and who has to keep it up to date.

The answer depends on where an Agent Skill comes from. Agent Skills are folders of instructions, scripts, and resources that extend Claude through the Messages API. Anthropic's pre-built Skills (`pptx`, `xlsx`, `docx`, `pdf`) are built and maintained by Anthropic and are available to all users. Custom Skills are uploaded and managed by the developer through the Skills API and are private to that developer's workspace. The fitting method becomes a custom Skill: the retailer maintains it, and it stays within the retailer's workspace. For printed fitting reports, the Anthropic-maintained `pdf` Skill needs no upload.